**Linked account** answers who a Developer API key acts as, and its value in the Claude Console's **Create key** dialog yields one of three key types for the Claude API:

- Your name, marked **(you)**, yields a personal key.
- A service account yields a service account key. This value can be picked only by organization admins.
- **Not linked** yields a legacy workspace key, which should not be used for new integrations.